Two sprints are set aside at a public library for glue code. The acquisitions assistant should spread book-review lookups across helper agents, and the developer expects to write routing rules, spawn each helper and merge several streams of output.

That glue code isn't needed with a multiagent session in Claude Managed Agents (beta). The coordinator, the agent that hands tasks to subagents, is given delegation tools automatically and decides when to use them. There is no orchestration code to write. The developer adds a `multiagent` block to the agent and describes in its `system` prompt when splitting makes sense. The Python client still creates one session and reads one stream:

```python
session = client.beta.sessions.create(
    agent=agent.id, environment_id=env.id, async_tools={"type": "enabled"},
    budget={"type": "limit", "max_list_cost": {"amount": "2500", "currency": "USD"}},
)
```

The budget amount is in cents, so `"2500"` caps the session at $25.00.